With roughly a third of a dollar to spend on each coding attempt, two single-model options appear in Anthropic's internal agentic-coding benchmark results. One solved 74.8% at $0.35 USD, and the other solved 77.8% at $0.33 USD. Both were tried only once per task, with 369 of 370 tasks scored. The 74.8% figure belongs to Claude Opus 5.5 at `low` effort, and the 77.8% figure to Claude Sonnet 5.5 at `high`, which is its default effort level.